The design principles of the Model Context Protocol (MCP) guide how protocol proposals are evaluated, how tradeoffs are weighed, and how MCP evolves. Their scope covers Specification Enhancement Proposals (SEPs) and extensions. They should not be confused with the architectural design principles in the MCP specification, which are a separate set describing how servers and clients are built.